Implementers of the Model Context Protocol (MCP) HTTP+SSE transport, or of `includeContext: "thisServer"` and `"allServers"` in `sampling/createMessage`, had never been given a removal date, although both were informally deprecated. Each was later classified as Deprecated with an earliest removal: three months after the policy became Final for HTTP+SSE, and Sampling's schedule under SEP-2577 for the `includeContext` values. With no earlier date to undercut, no commitment was shortened, and protocol behavior stayed the same. The process that did this is SEP-2596, created 2026-04-17.